Order matters when you disable risk detection, the agent review feature, on a self-hosted Claude Managed Agents server. Start with the agents that it paused: resume each one that should run again, because the console loses the ability to do so once the feature is off. Next, edit the settings file and apply the change. The edit is `serve: false` under `risk_detection`. Docker Compose deployments must also delete any overriding `CMA_RISK_DETECTION__SERVE` line from `.env` and follow the Docker Compose restart step.